**My understanding is that Anthropic's Claude SMB Tour workshops were hands-on and not only lectures. Is that right?**

That is right. Every stop on the Claude SMB Tour, Anthropic's free half-day workshop series for small businesses, paired AI fluency training (learning to understand and use AI well) with a hands-on Claude Cowork session. In that session, roughly 100 business owners opened their laptops and automated something real in their own business. Across the whole tour, more than 1,000 small business owners and operators attended, according to the September 10, 2026 account by Lina Ochman, Head of U.S. SMB at Anthropic.